`NewBetaToolFromJSONSchema`, in the `toolrunner` package of the Claude Go SDK, takes three arguments: a tool name, a description and a handler. It returns two values, the runnable tool and an error. A runnable tool is one that the beta tool runner executes when Claude calls it. The handler receives a `context.Context` and a typed input value, here the program's own `SearchDocumentsInput`, and returns a content union plus an error.

```go
searchDocuments, err := toolrunner.NewBetaToolFromJSONSchema(
	"search_documents",
	"Search documents for relevant information.",
	func(ctx context.Context, input SearchDocumentsInput) (anthropic.BetaToolResultBlockParamContentUnion, error) {
		return anthropic.BetaToolResultBlockParamContentUnion{
			OfText: &anthropic.BetaTextBlockParam{
				Text: fmt.Sprintf("Found 3 documents matching: %s", input.Query),
			},
		}, nil
	},
)
if err != nil {
	log.Fatal(err)
}
```